**Q: I'm regex-matching Claude Code's worktree resume errors in my Agent SDK app. Is there something sturdier?**

Yes. With `--output-format stream-json`, the `result` message for a refused resume includes a `startup_failure_reason` field, and your application can branch on it instead of matching error text:

| Value | Error it accompanies |
| :- | :- |
| `worktree_unverified` | `could not verify worktree` |
| `worktree_resume_refused` | `cannot resume into worktree` and `The worktree binding is kept` |

The second value covers two errors with different outcomes: `cannot resume into worktree` clears the session's binding to its git worktree, unless transcript writes are suppressed, while the other keeps it. Before Claude Code v2.1.274, the result carried no `startup_failure_reason` field.